**We replaced an old agent with a better one. What's the permission to delete the old one, `agents.delete`? Running Claude Models on Google Cloud (Anthropic managed).**

That permission isn't among the five for agents, because an agent can be archived but not deleted. Retire the old one with this call:

```
POST /v1/agents/{agent_id}/archive
```

The route needs the Google Cloud IAM permission `agents.archive`, which `roles/claude.user` and `roles/claude.admin` both include. With only `roles/claude.viewer`, the call fails with an HTTP 403 error. Agents differ here from sessions, environments and vaults, which each have a delete permission next to their archive permission. The complete agent set is `agents.create`, `agents.get`, `agents.list`, `agents.update` and `agents.archive`.